A board-game publisher has one Google Cloud project where freelancers upload artwork, and a developer suggests dropping Anthropic's bucket in there to save creating another project. The bucket would serve customer-owned storage in Enterprise Frontier Safeguards (EFS, in beta), so the project's role list decides who can reach its contents.

The Viewer role on a project is enough to download objects from all of that project's buckets. That includes any Transcripts and Safety Case files, which are not sealed: whoever downloads them can read them. People with Editor or Owner can go further and change or delete the objects. A freelancer with Editor access for artwork would have those powers over the EFS bucket as well.

The same reasoning covers sharing across Anthropic organizations. Let one project serve several of them only if you accept this level of access.